**Moving auto-pagination code from 1.x to 2.0.0 of anthropic-sdk-java**

A Java project that reached an auto-pagination class through one particular `*Page` or `*PageAsync` type has to change that reference when it upgrades to 2.0.0 of Anthropic's Java SDK. On 2025-05-22 that version shipped with breaking changes: some classes got improved names, and auto pagination was extracted into shared classes. The replacements to reference are `AutoPager` and `AutoPagerAsync`, found in the `core` package.